**Inheriting Another Team's Eval: What to Ask Before Tuning a Claude App**

An eval that runs is not yet an eval that can be trusted. When you take one over and plan to use `/claude-api hillclimb`, the workflow that improves a Claude-powered app round by round against a fixed eval, the must-pass checks before round 1 include five on the measurement. Each makes a useful question for the previous owners, with evidence requested.

- Can the eval detect a win of the size we want?
- Is the mechanism that the score depends on wired end-to-end?
- Does the headline number recompute from raw per-case results?
- Is the grading of the baseline fair and correct?
- Have the served model and the retry behavior been verified?

**Find out which runner they used.** The runner is the script that sends the cases and records results. `runner-scaffold.mjs` asserts the served model and the retry behavior by default. A runner that the team supplied itself needs both checked. Confirm which `model` served the requests, and confirm that request retries back off with jitter (randomized delay) and are counted rather than absorbed.

**Look closely at the graders behind the gates.** A grader written on someone else's machine may depend on that machine. For each grader that a gate relies on, confirm that it reads the artifact the agent actually writes. Then confirm that nothing beyond the fixture, the controlled setup of a case, can change its verdict. Host repo state, pre-seeded files and the wall clock are the examples to test. A grader that reaches outside its fixture reports on the environment instead of the agent.